**Chart version of an MCP tunnel release (Claude Enterprise)**

The Helm chart version is the label under which each release of the MCP tunnel stack in Claude Enterprise is listed. Release 3.0.0, for example, is the release whose `tunnel` chart carries version `3.0.0`. When the tunnel was installed with `helm`, this command displays the chart version of the install:

```bash
helm list -n mcp-tunnel
```

The version in that output tells you which release you are running.